`system_changed` is the `cache_miss_reason` type that Claude API cache diagnostics returns when the `system` parameter differs from that of the previous request. The typical cause is a timestamp, request ID or other per-request value interpolated into the system prompt. To fix it, make the system prompt a byte-stable constant and place the changing value in the `user` message that is about to be sent.